Developers who want Claude's help building an app with Adobe's React Spectrum component library can find a plugin for that job in the Claude marketplace on claude.com. The listing sums up its aim in one line: "Build apps with Adobe's React Spectrum component library." That plugin is named React Spectrum (S2).